**Q: I've done product counseling for years and check every launch against fixed categories. Am I right that what I list during product-legal setup ends up structuring the launch memos?**

Yes. In the product-legal plugin from Anthropic's claude-for-legal repository, the framework questions in Part 2 of the cold-start-interview skill feed the `/launch-review` skill, and the categories you check become the section headings of every launch memo. Claude asks whether you have categories that every launch is checked against, such as contractual, privacy, IP and regulatory. Two more questions belong to the same group: whether your review is a formal sign-off or advisory, and whether the output is a memo, a ticket comment or a Slack thread.